Moving through paged FHIR search results involves five possible destinations, each with its own label in the `link` array of the Bundle that a search returns. The current page's URL is labelled `self`. The two ends of the result set are `first` and `last`. Going back one page uses `previous`, which exists if the client is not on the first page, and going forward uses `next`, present if more results exist. These labels are the link relations documented in the pagination reference of Anthropic's `fhir-developer` skill in the Claude for Healthcare plugin.

```json
{
  "relation": "self",
  "url": "https://fhir.example.org/Patient?name=Smith&_count=10"
}
```